Two features sit on the roadmap of a used-bookstore network: a long-running assistant that researches rare editions on its own, and an overnight job that writes blurbs for new stock in bulk. The developer expects both to be handled like the shop's ordinary chat traffic.

The workspace uses Enterprise Frontier Safeguards (EFS), a Claude Platform beta that provides Zero Data Retention (ZDR). The features map to Claude Managed Agents and the Batch API, and EFS supports each only partly. Only some EFS workspaces can run Managed Agents sessions, and some organizations can't use the Batch API in an EFS workspace, so availability needs checking first. Neither is eligible for ZDR. Anthropic stores each session's data, including prompts and responses, and EFS doesn't cover it. A batch's prompts and responses are stored outside the customer's bucket for up to 29 days.